**Two commands to a live `https://` URL**

Two commands are enough to get from nothing to a live `https://` URL for a remote MCP server, on a free tier, according to `remote-http-scaffold.md` in the `build-mcp-server` skill of Anthropic's `mcp-server-dev` plugin. The condition is a different starting point: the server is built on a Workers-native scaffold rather than on Express. The platform is Cloudflare Workers, which the reference ranks as the quickest deployment option and covers separately in the file `deploy-cloudflare-workers.md`.